**How states publish Medicaid provider policy: formats recorded in STATES.md**

The fraud-detection skill in the anthropics/healthcare GitHub repository includes `state-policy/STATES.md`, a checklist for scraping state Medicaid policy documents. Each state has one row with the discovered index URL, a PDF count and notes on access. The rows from South Carolina through the District of Columbia are all marked done (`[x]`). Read together, the notes show that provider policy takes several forms.

Some states publish policy as administrative rules in HTML. Oregon has no provider manual, and its policy is the set of OAR Chapter 410 divisions. Oklahoma's OAC 317 Chapter 30 runs to about 85 per-specialty HTML Parts, accompanied by a Provider Billing Manual PDF. Kentucky pairs Provider Type Summary PDFs with 907 KAR regulations in HTML.

Other rule-based states use PDFs. Mississippi's Administrative Code Title 23 appears as 39 per-Part PDFs on one flat index, with an entire-code PDF also linked. New Mexico's Program Rules are the NMAC 8.3xx parts, about 75 PDFs in total. Nebraska's Title 471 NAC has about 43 per-chapter PDFs on the Secretary of State's React rules portal, where curl returns 200 but HEAD requests return 405.

A third group departs from PDF in its manuals. The MaineCare Benefits Manual (10-144 CMR Ch.101) has about 55 Chapter II sections, all DOCX. Arkansas offers a Section II DOCX per program, with shared Sections I and III. Montana's roughly 36 manuals are HTML pages that can be enumerated through `sitemap.xml`. Rhode Island mixes versioned PDFs with HTML-only Physician, Pharmacy and Home Health manuals.